**The advisor tool's two data handling statuses**

The advisor tool, a beta feature that lets an executor model consult a higher-intelligence advisor model mid-generation, carries a different status under each of two data handling categories. Under HIPAA, it is not eligible. Under zero data retention, it is eligible, with restrictions applying to Covered Models such as Claude Opus 5.6. Both statuses apply to `/v1/messages` requests that include the `advisor` tool, and the favorable one does not change the HIPAA result.